Import errors in the hookify plugin have two suggested checks in its README. The first is to ensure that Python 3 is available, which this command shows:

```bash
python3 --version
```

The second is to check that the hookify plugin is installed. Hookify is the plugin in Anthropic's claude-plugins-official repository that creates hooks from markdown rule files, and it requires Python 3.7+.